Fantasy league managers ask follow-up after follow-up, and each time Claude recomputes the same player rankings from scratch. The developer would like the Python variable holding those rankings to carry over to the next request.

Claude's code execution tool can keep Python interpreter state, such as variable bindings, but only when three conditions hold at once:

1. The tool version is `code_execution_20260120` or later.
2. Programmatic tool calling is in use, meaning code in the sandbox can call the request's other tools.
3. Later requests reuse the container by passing back the `id` of an earlier response's `container` object.

```python
tools=[{"type": "code_execution_20260120", "name": "code_execution"}]
```

Model choice matters too. Claude Haiku 4.5 accepts this tool type, yet programmatic tool calling and state persistence aren't available on it, so there it behaves like `code_execution_20250825`. A different supported model, such as `claude-opus-5-6`, is needed.